**Q: I have a batch of unrelated companies to research and would like to run them side by side. Is the plain `query()` function in the Python Claude Agent SDK enough, or do I need something with memory?**

Plain `query()` is the right choice. It is stateless, meaning each call is independent and carries nothing over from other calls, and parallel processing of independent research tasks is one of the cases it fits. The others are one-off research questions where context doesn't matter, and scenarios where you want fresh context for every query. You would need conversation memory, which `ClaudeSDKClient` provides, only if a later question relied on what an earlier one found.